**Data comparability in competitive-analysis**

The `competitive-analysis` skill in anthropics/financial-services sets data comparability rules for its competitive landscape decks. All competitor metrics must come from the same fiscal year, and any exception is flagged explicitly, as in "FY24" vs "H1 2024". Metric definitions must be the same across competitors. International figures are converted to USD, with a note giving the exchange rate and its date.